**Allowlist for copied activity types in the Compliance API Activity Feed? Need exact strings.**

Ten types get copied from the parent organization to linked organizations, and no others:

```text
sso_login_succeeded
magic_link_login_succeeded
social_login_succeeded
user_logged_out
sso_login_failed
magic_link_login_failed
org_sso_toggled
org_domain_sso_enforcement_updated
org_connector_domain_guard_updated
org_compliance_api_settings_updated
```

The first four cover sign-in and sign-out, the next two are failed sign-ins, and the last four are security setting changes. A copy is an extra record, with its own `id`, that a key restricted to one organization can read. Keep the start date in mind when testing against history: the feed does not backfill copies, and activities from before December 2026 have none, even for these ten types.